What did Helm keep from the original install of a research preview MCP tunnel? If the install used a Tunnels API key, a copy sits in Helm's release history Secrets and can be recovered from the cluster until the key is revoked. In Claude Enterprise, the fix is to have that key revoked before migrating and again whenever such a key is used afterward. The task goes to an Owner or Primary Owner, who uses **Manage keys** under **Tunnels API** in **Organization settings > Tunnels**.